**`action: "accept"` in MCP URL mode elicitation**

`action: "accept"` in a URL mode elicitation response reports that the user consented to the interaction, and nothing more. URL mode is the Model Context Protocol (MCP) feature, in specification 2026-07-28, that sends a user to an external URL. An accept response does not show that the interaction has finished, because it takes place out of band and the client is not directly informed of the outcome.

```json
{
  "action": "accept"
}
```